**I want three alternative taglines from one call, so I set `n=3` in my OpenAI SDK request to Claude. I got an error instead. Why?**

Claude's OpenAI SDK compatibility layer requires `n` to be exactly 1, and any other value returns a 400 error. Unlike most other unsupported fields, which are ignored quietly, this one fails the request. The response side matches: `choices[]` always has a length of 1. To gather three candidates, send three requests, as in this Python loop:

```python
import os
from openai import OpenAI

client = OpenAI(
    api_key=os.environ.get("ANTHROPIC_API_KEY"),
    base_url="https://api.anthropic.com/v1/",
)

for _ in range(3):
    response = client.chat.completions.create(
        model="claude-opus-5-6",
        messages=[{"role": "user", "content": "Write a bakery tagline."}],
        n=1,
    )
    print(response.choices[0].message.content)
```